Claude Fable 5.2 stands apart when the current lineup is measured against Claude Opus 4.7. It alone costs more, at $8 input and $40 output per million tokens against $5 and $25. It alone shares the `high` default for the effort parameter on the Claude API. Its adaptive thinking, where the model decides how much to think, is always on. Claude Fable 5.2 has a June 2026 reliable knowledge cutoff, a 1M-token context window, and 128K tokens of max output.